`claude_meetings_enabled` is a settings update type in the Claude Compliance API feed, `GET /v1/compliance/activities`. It records a change to the organization's Claude Meetings setting, which lets members add Claude to their meetings. A related type, `claude_meetings_external_guests_enabled`, records a change to the setting that lets Claude join meetings that include people from outside the organization. Both are delivered in the `updates` array of a `ClaudeOrganizationSettingsUpdated` activity.